One trailing slash decides what a city library's catalog key can reach. The developer wants Claude to authenticate on routes below `/v1/data/` and not on the separate `/v1/data-2` route.

In the Claude Tag API (beta, Claude Enterprise organizations only), a credential's `path_prefixes` list restricts which paths get the secret. The entry `/v1/data` is a text prefix, so it also catches `/v1/data-2`. The entry `/v1/data/` covers paths under it and leaves out `/v1/data` itself, which suits the library:

```json
{"path_prefixes": ["/v1/data/"]}
```

An empty list matches every path, and sending JSON `null` stores an empty list, so `null` opens the credential up instead of closing it. Prefixes are no substitute for the catalog service's own permissions. Restrict what the key can do at the service as well.